Campaigns, social media, dashboards, business context, audits and monitors, and users and teams each have a management tool named for them in one Claude marketplace plugin. In that order, the tools are `manage_campaign`, `manage_social_media`, `manage_dashboards`, `manage_business_context`, `manage_audits_and_monitors` and `manage_user_and_team`. The plugin that provides these six tools to Claude is Supermetrics Marketing Analytics.